"Teach Claude where your nonprofit keeps everything" is an example in Claude Academy's Claude for nonprofits collection. It follows an operations lead who is new to Claude and asks it to learn where her organization keeps everything. The idea behind the example is stated in its tagline: "Tell Claude where things live, once." It is listed under "See Claude for Nonprofits in action".